**Sonnet 5.5: what's the least thinking I can configure?**

On the Claude API, the lowest thinking setting for Sonnet 5.5 is this one:

```
thinking: {"type": "between_tools"}
```

Thinking is the reasoning the model writes before and between its answers and tool calls. `between_tools` doesn't remove all of it. The setting skips the up-front thinking that would come before a reply's first output, and it keeps a lighter amount of thinking between tool calls. It works only at `high` effort or below. Fully disabling thinking with `thinking: {"type": "disabled"}` isn't available on Sonnet 5.5; among Opus 5.5, Sonnet 5.5 and Haiku 5.5, only Haiku 5.5 accepts that.